# Design note: limits on request headers in Claude custom connectors

A custom connector in Claude points to a remote Model Context Protocol (MCP) server that you add by URL. A request header on such a connector carries a fixed credential, an API key for example, which Claude keeps and attaches to each request it makes to that server. You configure one in the **Add custom connector** dialog, where it shows **Request headers**: choose a name, enter the value as the server expects it, mark it **Required** or optional, and click **Add**. Three rules shape what a server can ask for.

**Names are controlled.** Every connector can use the standard authentication and routing names in the dialog's list, such as `x-auth-token`, `x-api-key`, and `authorization`. The **Custom header** choice accepts a different name, but Anthropic reviews and approves each custom name before Claude will send it to a third-party server. The review exists so that connector configuration can't become a way to send arbitrary header names. An unapproved name makes Claude reject the save and show an error. Approval is requested from Claude support.

**The count is capped.** One connector holds at most four request headers.

**Missing values are handled in two ways.** The **Required** setting decides what happens when a header has no value:

* Required, with no stored value at connection time: the connection fails.
* Optional, with no value: Claude sends the request without that header.

A server that reads its key from a listed name such as `x-api-key` needs no name approval, while one that uses its own header name depends on Anthropic having approved it.